**Q: Descrybe and Free Law Project both have Claude connectors for case law. How do they differ?**

Anthropic describes one as a set of research tools and the other as a link to a body of court data. The Descrybe MCP connector gives Claude legal-research tools for working with primary law: searching cases by concept or citation, checking treatment status, finding citing authorities and verifying quoted language. The Free Law Project MCP connector links Claude to CourtListener's millions of US court opinions, PACER dockets, judge profiles, oral arguments and citation data. Both appeared among the public-service connectors in Anthropic's "Claude for the legal industry" release. MCP connectors are the links that let Claude interact with outside systems like these.